# Incident review: an order-lookup assistant stopped answering

**System.** A support application ran on Claude Managed Agents. Each conversation was a session, meaning one run of a stored agent. The backend read agent output from `GET /v1/sessions/{id}/events/stream`, the server-sent events (SSE) stream that is the primary way to receive output in real time. The agent had a custom tool for order lookups, which the backend executed itself.

**Sequence.** The backend restarted during a deploy while an `agent.custom_tool_use` event was awaiting its answer. The session went idle. The new process reopened the stream and listened, but it never sent the `user.custom_tool_result` for that call. The customer typed again, and the `user.message` came back as a 400.

**Cause of the hang.** The SSE stream has no replay. A drop during a pending tool call leaves the session deadlocked, since the reconnected client resolves nothing. The same happens with an `agent.tool_use` or `agent.mcp_tool_use` whose `evaluated_permission` is `ask` and which awaits a `user.tool_confirmation`.

**Cause of the 400.** Events sent to a `running` or `idle` session normally queue and are processed in order. A session with `stop_reason: requires_action` is an exception: it accepts only settle events, which resolve what is pending, and rejects a `user.message` unless it has async tools. This session had none. A session paused at `budget_reached` is the other exception, and it resumes once the budget is changed or removed.

**Fix.** The backend now runs these steps on every connection, including the first:

1. Open `GET /v1/sessions/{id}/events/stream`.
2. Fetch `GET /v1/sessions/{id}/events`.
3. Discard duplicates by event ID.
4. Proceed, answering any tool call still unresolved.